### Three places that can start a policy executable

The macOS plist, the Windows HKLM registry, and the managed settings file are the only locations from which Claude Code will launch an executable that computes managed settings. Being one of the three isn't sufficient, though. The location must also be the managed source that `"first-wins"` selection would pick, since Claude Code looks for the key there alone. If a different kind of source is picked, no helper runs. These conditions govern the `policyHelper` setting.